A warehouse assistant has Claude work through long restocking plans and then call tools that place supplier orders. The developer's final step appends whatever came back last and executes every tool call in it. That step needs one exception. The app uses Resumable Messages, the beta feature of the Claude API that continues a paused turn in a later request with a resumption token. Normally, when the turn ends with a value such as `end_turn`, the last response's `content` joins the turn's `assistant` message.

In rare cases, the last response reports `schema_enforcement_failed`. The app should then discard that response, leaving its `content` out of the `assistant` message, and it must not run any of the tool calls that the response contains. For this warehouse, no order from that response is placed.